**Q: First time using Claude Cowork for board prep. Where do I put my files, and where does the finished deck end up?**

Drag the files you'll use into one folder and point Claude Cowork at it as the working folder. For exec variance slides you need three: the variance workbook, last quarter's deck and the list of known one-timers (non-recurring items). Cowork reads from that folder and writes the .pptx back to it, so the finished deck lands beside the inputs. A March folder might look like this:

```
FY26-Close / Board-prep / March
  variance-mar-2026.xlsx
  Q4-board-finance.pptx
  known-one-timers.md
```